A ticketing platform's agent already has a company-wide `code-review` guide attached in its configuration. The payments team's GitHub repository holds a guide with the same name, and the developer is about to rename one out of fear that it will overwrite the other.

Claude Managed Agents (beta) keeps both. Skills, which are reusable folders of instructions, reach an agent through its `skills` array or from the root `.claude/skills` directory of a repository mounted on a cloud sandbox session. The two routes work alongside each other.

When a repository skill shares a name with an attached skill, both are available, and the agent receives each one with its own path. The same holds when the matching name comes from another mounted repository. She can mount the payments repository through a `github_repository` resource without renaming either guide.